**Registering a customer's key with the Admin API**

Create, validate, then stop: that is the Admin API sequence for a key held by a platform's customer under Enterprise Frontier Safeguards (EFS) on Claude Platform. The attach step is left out here, and the key is supplied later as `external_key_id` when the linked workspace is created. One addition sets this apart from ordinary external key registration, which is naming the customer's user profile. The field is `UserProfileID` in C# and Go, `userProfileID` in PHP, `userProfileId` in Java, and `user_profile_id` in the API itself.